**Does adding the browser toolset switch on every capability?**

*On the computer toolset all members are enabled by default, so I figured browser use works the same way.*

It doesn't. The Claude API's `browser_toolset_20260801` leaves four member tools off by default: `javascript_exec`, `file_upload`, `read_console` and `read_network`. You enable them through the toolset's `configs` map.

Two conditions should both hold before you turn one on: your executor (the code in your application that performs Claude's browser actions) implements it, and the task needs it. An agent that only reads pages and clicks links has no reason to get `file_upload`. Take particular care with `javascript_exec`, which runs with the page's full privileges; use it only in sessions that hold no credentials.